One agent definition can serve many sessions in Claude Managed Agents, which is why the minimal PHP flow is split in two. The model, system prompt and tools are saved once on an agent, and each session later refers back to it. A session cannot start until its agent exists. Step one is therefore `$client->beta->agents->create(...)`, and step two is `$client->beta->sessions->create(...)`, both in the PHP SDK's beta namespace.

```php
// Setup, run once; keep the ID
$agent = $client->beta->agents->create(
    name: 'Repo Reviewer',
    model: 'claude-opus-5-6',
    system: 'You review code changes.',
);

// Per run; $environment already exists
$session = $client->beta->sessions->create(
    agent: ['type' => 'agent', 'id' => $agent->id, 'version' => $agent->version],
    environmentID: $environment->id,
);
```